**I'm new to Claude Managed Agents and I'm writing a switch statement for the reasons a session can go idle. Which cases do I need, and which one is the happy path?**

The reason is in `stop_reason.type` on the `session.status_idle` event, and there are four values to cover:

- `end_turn` is the happy path: normal completion.
- `requires_action` means the agent is waiting for an event from your client, such as a tool confirmation or a custom tool result.
- `retries_exhausted` is a terminal failure.
- `budget_reached` means the session paused at its spend cap.

Of these, `requires_action` is the one where your stream loop keeps going. Break on the other three, with one qualification: after `budget_reached`, you can resume the session by changing or removing its `budget`.